# Linkly Plugin for Claude: A Briefing

**What it is.** Linkly is a plugin listed in the Claude marketplace, at claude.com/marketplace/plugins/linkly. Its listing names three purposes: creating branded short links, tracking click analytics, and keeping the links in documents healthy.

**What powers it.** The plugin is, in the listing's words, "powered by the official Linkly MCP connector." MCP stands for Model Context Protocol.

**What it includes.** Two components come with the Linkly plugin, one skill and one command.

1. The `link-hygiene` skill audits, shortens, and tracks the links found in a document, a README, or a campaign. Its listed abilities are bulk-shortening links with consistent UTM tags (tracking parameters attached to a URL), checking click performance, and finding dead or underperforming links with Linkly analytics.
2. The `/shorten` command shortens one or more URLs with Linkly. Naming the link is optional.

**How the components map to the purposes.** Shortening appears in both components, since `/shorten` exists for that job and `link-hygiene` can shorten links in bulk. Click analytics shows up in `link-hygiene`, which checks how links are performing. Link health also belongs to `link-hygiene`, through its audit of the links in a document, README, or campaign and its search for links that are dead or underperforming.